**Entity documentation standard in data-context-extractor**

The data-context-extractor skill (data plugin, Anthropic's anthropics/knowledge-work-plugins repository) specifies six fields for entity documentation in a generated data analysis skill, where an entity is something like a user, account or organization. Entity Name is what it is called, and Definition is what it represents in the business. Primary Table is where to find it, and ID Field(s) says how to identify it. Relationships describes how it relates to other entities. Common Filters lists standard exclusions, such as internal and test.